**Removing a memory store from the command line**

To permanently remove a memory store, plus every memory and memory version in it, from a shell, a developer sends one `DELETE` request to `https://api.anthropic.com` with an API key, a version header and a beta header:

```bash
curl https://api.anthropic.com/v1/memory_stores/$MEMORY_STORE_ID \
    -X DELETE \
    -H 'anthropic-version: 2026-10-21' \
    -H 'anthropic-beta: agent-memory-2026-07-22' \
    -H "Authorization: Bearer $ANTHROPIC_API_KEY"
```

This irreversible curl command calls Delete a Memory Store, a beta endpoint of the Claude API.